**Q: I believe removing one Zoom webinar panelist and clearing out all of them share a single OAuth scope. Is that correct?**

That's right. The Zoom plugin's granular-scopes reference, part of Anthropic's knowledge-work-plugins repository, lists `webinar:delete:panelist` for both the Remove a panelist endpoint and the Remove all panelists endpoint.

The other panelist operations have scopes of their own. List panelists uses `webinar:read:list_panelists`, and Add panelists uses `webinar:write:panelist`. Every one of these panelist scopes is also listed with an `:admin` suffix and a `:master` suffix, giving strings such as `webinar:write:panelist:admin` and `webinar:delete:panelist:master`.